**Status of hallucination in Claude**

Hallucination, the error in which an AI model makes something up, has not been eliminated from Claude. Anthropic has seen improvements with each new version of Claude and has put a lot of work into reducing these errors, but Claude still sometimes hallucinates. Anthropic describes hallucination as an ongoing challenge for the entire AI field and not at all a solved problem.